Code execution has no context-window pricing tier and is not attributed to a specific model, so in the legacy Claude Enterprise usage report its grouped rows can show null instead of `0-200k` or `200k-1M`, and null instead of a model name. Some flat fees also lack a model. Usage whose inference region was never set shows neither `global` nor `us`, and the filter `inference_geos[]=not_available` selects exactly those rows. The affected fields are `context_window`, `model` and `inference_geo` in the Claude API's `GET /v1/organizations/analytics/usage_report` (Claude Enterprise plan, `read:analytics` scope).